**Breaking up a 400-line agent prompt**

An inventory agent with a 400-line prompt is the starting point of a Code with Claude workshop run by Anthropic. The exercise splits that agent into three kinds of parts on Claude Managed Agents: skills, code execution and `callable_agents`. Every step is checked with evals. The materials live in the `agent-decomposition/` directory of `anthropics/cwc-workshops`, under the title "Compose Multi-Agent Systems with Skills and MCP".